**Checking what your organization set on a connector tool**

To learn whether a tool on a claude.ai connector (an MCP server from claude.ai) requires approval or is withheld, run `/mcp` in a Claude Code session that fetches connectors itself, such as a terminal session. The values shown are your organization's per-tool controls, `ask` and `blocked`. Claude Code loads them when it starts and handles enforcement locally everywhere except the local and SSH sessions of the Claude desktop app.